A backend engineer at a tutoring company needs the credential that lets a lesson-summary bot join a call in a particular tutor's name. The bot-authentication reference in the partner-built Zoom plugin for Claude calls this the OBF (On-Behalf-Of) token and gives two steps. First, the app obtains an OAuth access token, the same way as for a ZAK (Zoom Access Key) token:

```bash
curl -X POST "https://zoom.us/oauth/token" \
  -H "Authorization: Basic {BASE64(client_id:client_secret)}" \
  -d "grant_type=authorization_code&code={auth_code}&redirect_uri={redirect_uri}"
```

Second, it requests the OBF token for one meeting, passing the access token as a bearer header:

```bash
curl -X GET "https://api.zoom.us/v2/users/me/token?type=onbehalf&meeting_id={meeting_id}" \
  -H "Authorization: Bearer {access_token}"
```

The response is JSON with a `token` field holding the credential. The required OAuth scope is `user:read:token`, so the engineer's app must have that scope. It differs from the ZAK scope, `user:read:zak`.